Spellbook, the legal AI company whose Claude-powered agents draft and review contracts in Microsoft Word, applies zero data retention across its product, according to Anthropic's case study. It also keeps the agents' reach deliberately narrow. Edits are confined to specified paragraphs, a limit that is in place so a customer's contract can't leak.